One family has been with a planner for many years, and nearly every recorded meeting restates the same accounts, children and retirement hopes. He doesn't want a prep document that repeats it all. The `/pre-meeting` skill in Anthropic's Claude for Financial Advisors plugin handles meeting notes with a rule it calls "Fan out, then dedupe."

Claude first resolves the household's contacts in the meeting-intelligence tool (for example Zocks), then lists their past meetings, then pulls AI results and summaries for each meeting. After that it collapses the material into one current picture instead of listing every copy. The skill gives its reason: per-meeting extractions repeat near-duplicate household and financial detail across meetings, and a long-standing household can return dozens of results and summaries.